**Q: What does an entry in the `## Open inquiries` block look like in claude-for-manufacturing?**

Anthropic's claude-for-manufacturing plugin gives each open inquiry one pipe-separated line in that block of its private Open work page. The order is fixed: RFQ reference, customer, the intake form's file on the page, `paused_at_step`, `waiting_on`, `stale_after` (an ISO date) and `bid_decision_state`.

```
- EH-RFQ-0912 | Example Hydraulics | file: inquiries/example-hydraulics-EH-RFQ-0912.intake.txt | paused_at_step: 5 | waiting_on: customer answers to Q1-Q3 | stale_after: 2026-11-17 | bid_decision_state: draft
```

The line carries the estimator's decision state, so a stale check never resurfaces a declined inquiry. On quote, decline or withdrawal, the line moves to `## Closed` with the date.